**The output schema of `get_forecast` in Ruby**

`get_forecast`, in the Ruby version of the Model Context Protocol (MCP) weather server tutorial, declares its structured result as an object with three required properties: `latitude`, `longitude` and `periods`. The `periods` array is ordered soonest first, and each entry has six required fields, of which `temperature` is an integer and the rest are strings. With the Ruby MCP SDK:

```ruby
output_schema(
  type: "object",
  properties: {
    latitude: { type: "number", description: "Latitude the forecast is for" },
    longitude: { type: "number", description: "Longitude the forecast is for" },
    periods: {
      type: "array",
      description: "The forecast periods, soonest first",
      items: {
        type: "object",
        properties: {
          name: { type: "string" },
          temperature: { type: "integer" },
          temperature_unit: { type: "string" },
          wind_speed: { type: "string" },
          wind_direction: { type: "string" },
          detailed_forecast: { type: "string" }
        },
        required: ["name", "temperature", "temperature_unit", "wind_speed", "wind_direction", "detailed_forecast"]
      }
    }
  },
  required: ["latitude", "longitude", "periods"]
)
```